A memory store's mount-path slug under `/mnt/memory/` comes from the store's human-readable label, which can run from 1 to 255 characters. When you list stores with the Anthropic Terraform provider, the `anthropic_beta_memory_stores` data source reports that label for each object in its `items` list through the `name` attribute.

```hcl
data "anthropic_beta_memory_stores" "stores" {}

output "first_store_name" {
  value = data.anthropic_beta_memory_stores.stores.items[0].name
}
```